**How do I see what's left of my Claude usage bundle?**

*I bought the $50 bundle last week and have been chatting with Claude since. Where does the remaining amount show up, and when does it start shrinking?*

Look in your usage dashboard, where the balance of your Claude usage bundle appears. A bundle is a discounted, prepaid amount of usage credits, offered on Pro, Max, Ultra, and Team plans. The balance draws down as you use Claude beyond your plan's included limits. That means activity inside your plan's normal allowance leaves it untouched. If you have stayed within your limits all week, your chats haven't spent any of the bundle's credits yet.